"Does our product support SSO with Okta?" is a customer question. "Has this bug been reported before? What's the known workaround?" is an issue investigation. "What did we tell Acme Corp last time they asked about this?" is account context. A general subject relevant to support work counts as topic research. Deciding which of these four types a request belongs to is the first workflow step that the customer-research skill, part of Anthropic's customer-support plugin, sets for Claude.